**On Microsoft Foundry my Claude requests have no `speed` field at all. What do I change to drop out of fast mode after a rate limit error?**

Change the deployment you send to. On Claude in Microsoft Foundry, the deployment sets the speed. Fast mode has its own model IDs ending in `-fast`, and requests to those deployments leave out `speed`, so there is no parameter to remove.

For Claude Opus 5.5, send the first attempt to a deployment of `claude-opus-5-5-fast`. When it hits the rate limit, catch the error and retry on a deployment of the standard model, `claude-opus-5-5`. This differs from the Claude API, where the fallback is to resend without `speed: "fast"`. Expect a prompt cache miss on the retry, because fast and standard requests don't share cached prefixes.